**What am I meant to reflect on at the end of the intro lesson of AI Capabilities and Limitations?**

The introductory lesson of this Claude Academy course closes with two reflection prompts. The first draws on the list of 4–6 AI tasks you made in the "Mapping Your Current AI Use" exercise: which of them felt "safe" to hand to AI, which felt risky, and can you articulate why yet?

The second asks for one AI behavior you've noticed but couldn't explain at the time. It can be a good behavior or a bad one, so a result that surprised you by working well counts just as much as a failure.